Suppose you host the sandbox for a Claude Managed Agents (beta) agent and your firewall blocks every site except your help center. The agent's web searches and web fetches are still not limited by those rules. Anthropic's servers execute the two web tools, which puts them outside what your firewall governs. To narrow what `web_search` and `web_fetch` can use, configure each tool's domain list, such as an allowlist in `allowed_domains`.